**Our router sometimes drops a Claude Fable 5.2 conversation back to Claude Fable 5.1. How should we treat the reasoning blocks in the history, and does the older model pick them up?**

Send `thinking` blocks back unchanged on every turn, including the empty ones.

After a router or fallback moves the conversation to Claude Fable 5.1, that model runs without Claude Fable 5.2's thinking blocks, because it can't read them. The API drops them, the request succeeds, and you aren't billed for the dropped input tokens. Cost and latency can rise on the first turn after the switch, since the model is working without that reasoning. With the `thinking-binding-controls-2026-08-01` beta header, `input_transformations` lists each dropped block with `reason: "model_binding_mismatch"`.